To save time, a volunteer at an amateur astronomy club proposes one catch-all setting so that every project in the club's GitHub organization can call the Claude API from Actions. Several projects accept pull requests from strangers.

The setting is a Workload Identity Federation (WIF) federation rule, which decides which workflow runs may trade GitHub's identity token for an Anthropic access token. His draft contains only `subject_prefix: "repo:your-org/*"`. That prefix matches every repository in the organization. Without a `ref` constraint, it also matches `pull_request` runs triggered from forks, so anyone able to open a pull request against a matching repository could obtain a federated Anthropic token.

The `match` block should be locked to the narrowest scope that fits, such as one repository and one branch:

```json
"match": {
  "subject_prefix": "repo:your-org/your-repo:*",
  "audience": "https://api.anthropic.com",
  "claims": {
    "ref": "refs/heads/main",
    "repository_owner": "your-org"
  }
}
```